Whether she could hold a spoken conversation with an AI in Korean, her first language, was the question a nursing student put to her roommate, who in turn wondered about Portuguese. Both languages are covered in Claude's voice mode. With the beta update of July 23, 2026, voice mode began speaking many more languages, including French, German, Hindi, Indonesian, Italian, Japanese, Korean, Portuguese and Spanish. Anthropic introduces those nine with the word "including," so they are named examples from the expanded set. Neither student has to pay to speak in her own language, because the Free plan includes every available language in voice mode. Paid plans differ in other ways: they add Claude Opus, Claude Sonnet and all connected tools.